Nobody at a hiking-guide publisher can explain what makes a trail description work, yet everyone agrees that the write-up for one alpine loop is exactly right. The developer automating new descriptions needs written criteria and is staring at an empty file.

She is setting up an outcome in Claude Managed Agents (beta), which requires a rubric: a markdown document of criteria that a grader uses to score the agent's work. When no rubric exists, one can be derived from a good example in three steps:

1. Hand Claude the known-good artifact, in this case the alpine loop write-up.
2. Ask Claude to analyze what makes the content good.
3. Convert the analysis into a rubric of explicit, gradeable criteria.

Starting this way often yields better results than drafting criteria with no example in front of you.